**Which model became Claude Code's default Opus in September 2026**

A 1M context window, pricing of $4/$20 per million tokens (Mtok) and cache reads at $0.20 per Mtok: these were the terms of the model that took over as Claude Code's default Opus model on September 22, 2026. Other models have their own cache read prices, so the $0.20 rate should not be assumed for them. The change shipped in Claude Code 2.1.280, and the model was Claude Opus 5.5, identified as `claude-opus-5-5`.